Eighteen tools let Claude make, change and publish real websites from a chat. Eight of them have "website" in the name: `create_website`, `edit_website`, `my_websites`, `publish_website`, `read_website`, `start_website`, `website_details` and `website_enquiries`. Two refer to domains, `check_domain` and `connect_domain`. The remaining eight are `add_booking`, `add_item`, `browse_styles`, `contact_button`, `import_page`, `request_change`, `search_check` and `site_qr`. Together they form the tool list of the WeInc connector in the Claude marketplace.